**Q: Minimum token limit for compaction on Claude Opus 5.6? I use the Go SDK.**

Set `MaxTokens` to at least 16,000. When effort, the main control for how much Claude Opus 5.6 thinks, is `xhigh` or `max`, set it to at least 64,000 and stream the response. The parameter is `max_tokens` in the Claude API, `MaxTokens` in Go and C#, and `maxTokens` in Java and PHP. Compaction is in beta, and the room matters because Claude Opus 5.6 wrote longer summaries than Claude Opus 5.5 in Anthropic's testing. A limit of 4,096 often produced no summary for a long conversation.